Preparing a folder of inputs, such as log files for an agent to analyze, and exposing that folder as the agent's working directory is one way to supply data in self-hosted Claude Managed Agents. The folder is staged first and then mounted, and you pick up the analysis after the container exits. These steps are the ones to follow when you start a container for each session.